**Moving customer traffic to your second organization**

After routing some end-customer requests from your Claude API organization to your organization on Claude Platform on AWS, you may see `400` errors of type `invalid_request_error` for `uprof_` IDs that worked before. Both organizations being yours is not enough, because the check looks at whether the request and the user profile come from the same one. This applies outside Microsoft Foundry. The fix goes through your Anthropic account team, who can set up user profile sharing from one organization to the other.